**Code review: a startup script for Workload Identity Federation**

This script is meant to make the Anthropic SDK authenticate through Workload Identity Federation (WIF), which exchanges an identity provider's JWT for a short-lived Anthropic token. No profile is active, and the federation rule is enabled for two workspaces.

```bash
export ANTHROPIC_API_KEY=""
export ANTHROPIC_FEDERATION_RULE_ID="fdrl_..."
export ANTHROPIC_IDENTITY_TOKEN_FILE="/var/run/secrets/anthropic.com/token"
```

**Line 1.** `ANTHROPIC_API_KEY` and `ANTHROPIC_AUTH_TOKEN` outrank federation, so the author is right to want the key gone. Blanking it is the wrong method. An exported empty string can still win its precedence slot, and authentication then fails with an empty credential. Use `unset`.

**Missing organization.** Without a profile, the SDK needs three things: `ANTHROPIC_FEDERATION_RULE_ID`, `ANTHROPIC_ORGANIZATION_ID`, and either `ANTHROPIC_IDENTITY_TOKEN` or `ANTHROPIC_IDENTITY_TOKEN_FILE`. With the organization UUID absent, it reports missing credentials and attempts no exchange.

**Missing workspace.** A rule enabled for all workspaces or for more than one requires a workspace in the request. Omitting it yields `401 authentication_error`, logged in the Claude Console authentication history as `workspace_id_required`. Setting `ANTHROPIC_WORKSPACE_ID` resolves it.

**Token path.** The SDK opens the token file lazily, at exchange time. A path that does not exist appears as a file-not-found error on the first request. Please confirm that the projected-token volume is mounted at this location.

Revised script, with placeholder IDs:

```bash
unset ANTHROPIC_API_KEY
unset ANTHROPIC_AUTH_TOKEN
export ANTHROPIC_FEDERATION_RULE_ID="fdrl_..."
export ANTHROPIC_ORGANIZATION_ID="<organization UUID>"
export ANTHROPIC_WORKSPACE_ID="wrkspc_..."
export ANTHROPIC_IDENTITY_TOKEN_FILE="/var/run/secrets/anthropic.com/token"
```